**I have an AWS account. Is that enough to start calling Claude on Bedrock?**

*Account's created, and I haven't installed any AWS tooling. What else is really required?*

The account also needs Amazon Bedrock model access enabled for the Claude models you intend to use. Amazon Bedrock sets access criteria for each Claude model individually, so check every model that your application will call on the Amazon Bedrock model access page of the AWS console.

You can skip the AWS CLI if you like. For Claude in Amazon Bedrock, which serves the Messages API on the `bedrock-mantle` endpoint, an installed and configured CLI is optional and helps with credential management.